After upgrading Claude Code from v2.1.250 to a current release, a Max subscriber noticed summaries being prepared before her context filled up. She had never edited any setting for this.

The default changed between those versions. The `precomputeCompactionEnabled` setting governs precompute compaction, in which Claude Code summarizes the conversation in the background before automatic compaction. From v2.1.219 until v2.1.283, its default was `false`. Now the key is unset by default, so the feature is on for Pro, Max, Ultra and Team plans in sessions where it is available. Each background summary counts toward usage.

The key is a Boolean and can go in any settings file: user, project, local or managed. To restore the earlier behavior:

```json
{
  "precomputeCompactionEnabled": false
}
```